**Q: As I understand it, I can edit a hookify rule and it applies without restarting anything. True?**

True. In the hookify plugin from Anthropic's claude-plugins-official repository, changes to rule files take effect immediately, with no restart needed. The `/hookify:list` command, which shows the rules configured in a project, ends its output with a footer carrying this reminder:

```
**Remember**: Changes take effect immediately - no restart needed
```

The reminder follows the footer's instructions for editing a rule's `.local.md` file, setting `enabled: false` or `enabled: true` in its frontmatter, removing the file and creating a rule with `/hookify`. The plugin's README makes the same point, saying that rules take effect on the very next tool use.